`ahrefs-api-readiness` is one of the twelve read-only Agent Skills in Ahrefs Skills - Automations.app, a plugin in the Claude marketplace. Its job is to plan read-only use of the Ahrefs API. The planning takes four things into account: permissions, endpoint entitlements, usage units, and licensing.